An amateur football league's fixture-scheduling service already reaches Claude through Amazon Bedrock. The maintainer wants an assistant that reshuffles rained-out matches without supervision, and he fears that means moving to another provider or writing the agent machinery himself.

Claude Managed Agents, Anthropic's feature for creating autonomous agents, is offered on Amazon Bedrock, so the league can stay where it is. Four platforms carry the feature:

- Claude API: beta
- Amazon Bedrock: beta
- Claude Platform on AWS: beta
- Claude Models on Google Cloud (Anthropic managed): beta

Switching platforms would not get him a non-beta version, since even the Claude API lists Managed Agents as beta. He can plan the rescheduling assistant on Bedrock and mark it in the project plan as depending on a beta feature.